**"Test connection" failed while setting up Claude-issued auth. What now?**

Three checks apply when this test fails for Claude-issued auth, the beta Enterprise-managed auth option on Team and Enterprise plans in which Claude signs members in to a connector. First, look in the connected service's admin console and confirm that your organization's issuer URL was added as a trusted issuer in the correct workspace. Second, verify that the tenant ID pasted into Claude's tenant field is right. Third, make sure the workspace has an account with your own email address. Claude-issued auth matches users by email, so your Claude email has to exist on an account there.